A finance manager preparing a board update keeps two windows open: a chat assistant in one and her deck in the other. She copies suggestions across by hand, then spends an hour fixing text boxes. What she wants is to improve the slides in the place where they live.

Claude for PowerPoint fits this, because it refines slides without her leaving PowerPoint. She types requests into Claude's built-in chat interface, and Claude works on the deck itself. Through that chat she can add new slides, edit individual sections and elements, and transform text-heavy slides into native PowerPoint visuals and charts. For the board deck, that could mean asking for an extra slide on a topic the deck skips, selecting one section or title and asking for an edit to it, and asking for a crowded bullet slide to become a visual layout.